Before the Claude API can hand OpenTelemetry spans to your OTLP endpoint, it has to resolve the hostname, connect, and set up TLS. When the name is nonexistent or has no public IP address, expect "Invalid address". A lookup that breaks, say on a DNS server error, likely appears as "Temporary DNS failure". Trouble with TLS, a certificate problem for instance, likely appears as "TLS failure". If the API can't connect to the endpoint, the Claude Console's **Delivery** column likely reports "Connection failure".